A Claude Tag connector holds a service account credential that belongs to the agent identity, the identity Claude acts under in Slack channels. The credential is shared by everyone in the channels where the connector applies. Any member of one of those channels can ask Claude to act with it, which makes whatever the connected account can read or write available to every member of those channels.